Students, researchers, clinicians, and educators are the four groups named as intended users of one research connector for Claude, and the description extends to anyone else who wants answers grounded in published research. The connector is Consensus, and this account of its audience comes from its own Claude marketplace listing, which carries the tagline "Explore scientific research."